**Naming the workspace when a Claude API key isn't scoped to one (PHP)**

If an API key is not scoped to a single workspace, a PHP application names the workspace itself, and the Claude API PHP SDK offers two routes. One covers the entire client: a middleware function adds the `anthropic-workspace-id` header to outgoing requests, as shown below. The other is chosen call by call, by passing `workspaceID:` on every `create()`.

```php
use Psr\Http\Message\RequestInterface;
use Psr\Http\Message\ResponseInterface;

$addWorkspace = function (RequestInterface $request, callable $next): ResponseInterface {
    if (!$request->hasHeader('anthropic-workspace-id')) {
        $request = $request->withHeader('anthropic-workspace-id', 'wrkspc_...');
    }

    return $next($request);
};

$client = new Anthropic\Client(requestOptions: ['middleware' => [$addWorkspace]]);
```